Token, region and API version are the settings a Rust developer lines up to call `us.anthropic.claude-opus-4-6-v1` on Amazon Bedrock with a bearer token instead of AWS credentials. The version setting is there because models numbered 4.6 or lower need `anthropic-version` set to `bedrock-2023-05-31` through `.default_header`. In Anthropic's Rust SDK, all three are chained onto `bedrock::ClientBuilder::from_env()` from `anthropic::platforms::bedrock`, and the token is wrapped in `bedrock::Auth::ApiKey`.

```rust
let client = bedrock::ClientBuilder::from_env()
    .auth(bedrock::Auth::ApiKey("your-bearer-token".into()))
    .region("us-west-2")
    .default_header("anthropic-version", "bedrock-2023-05-31")
    .build()?;

let model = "us.anthropic.claude-opus-4-6-v1";
```